A research lead, Ingrid, has found a web page describing a Managed Agents pattern that she wants her group to use. Her colleague Dev would rather begin from one of the Console's ready-made starting templates.

Claude Code 2.1.290 added one command with two forms that covers them both:

```
/claude-api managed-agents-onboard <url>
/claude-api managed-agents-onboard <quickstart-name>
```

Given a URL, the command sets up the Managed Agents pattern that the page describes as `ant apply` files, so Ingrid passes the page's address. Given a quickstart name, it builds that Console quickstart template with the `ant` CLI. Dev wants the template called `deep-researcher`, so he types:

```
/claude-api managed-agents-onboard deep-researcher
```

The argument is what separates the two uses: a page address for a described pattern, a template name for a quickstart.